**Upload endpoint for session input files?**

*Writing a thin HTTP wrapper around Claude Managed Agents. Which method and path uploads a file, and what's the SDK equivalent for the services that use it?*

Send a `POST` to `/v1/files`. The SDK counterpart is in the beta namespace, shown here in TypeScript syntax:

```ts
await client.beta.files.upload({ file });
```

This is the Upload operation of the Files API, which stores files for use as Managed Agents session resources. The path has no ID segment, unlike the metadata, download and delete operations, which address an existing file under `/v1/files/{id}`. To see what is stored afterward, call `GET /v1/files` without a `scope_id` filter, which returns all files uploaded to your account.